In "Claude for Nonprofits: Moving Your Workflow Beyond Chat", Anthropic gives one nonprofit example for each step past chat with Claude. A Project holds a team's grant context so that no one has to re-explain the program. A Skill codifies the team's best prompt so that everyone gets the good version. A Connector pulls donor data straight from where it is kept, replacing a pasted CSV.